A UX lead shared a prototype board with her stakeholders, and it came back with comments scattered all over it, some answered, many not. She needs the threads handled and a clear list of next steps. The Miro connector lets Claude act on feedback agentically, meaning Claude takes actions on the board itself instead of only describing them. According to the connector's listing, Claude can read and resolve comments, reply in-thread, and convert scattered team discussion into a clear list of action items right on the Miro board. She asks Claude to go through the comments, reply where a question is still open, resolve the threads that are settled, and gather the remaining requests into an action list placed on the same board.